**If my session store backend goes down mid-chat, the Python Agent SDK will stop the conversation, so I'll know right away. Correct?**

No, the conversation carries on. In the Claude Agent SDK for Python, a `SessionStore` receives a mirror of the transcript through its `append()` method. When `append()` fails, the failure is logged and a `MirrorErrorMessage` is emitted, but the conversation is never blocked.

That means a backend outage can leave gaps in the mirrored transcript while the conversation proceeds as usual. A production deployment should monitor for `MirrorErrorMessage` so those silent gaps get noticed. This applies to all the reference adapters: S3, Redis and Postgres.